**Q: For MCP Enterprise-Managed Authorization, once the user has logged in to my client, I can throw away whatever the login returned, right?**

No, keep it. An MCP client implementing Enterprise-Managed Authorization has to support single sign-on (SSO), with users authenticating to the client through the enterprise identity provider (IdP). That login produces an Identity Assertion, which is either an OpenID ID Token or a SAML assertion. The client must save it, because it is needed later: the client presents the assertion when it asks the IdP for an ID-JAG (Identity Assertion JWT Authorization Grant), the token it then trades for an MCP access token.